**`hookSpecificOutput.classifierContext` for `PostToolUse` hooks**

`classifierContext` is a field that `PostToolUse` hooks can return inside `hookSpecificOutput` in the Claude Agent SDK for TypeScript. Version 0.3.236 introduced it. The value is a short note about a tool call's result, asserted by the host application, and the permission classifier of auto mode reads it alongside that result. This fragment of hook output shows where the field sits:

```ts
{
  hookSpecificOutput: {
    classifierContext: 'This output came from the staging test run.',
  },
}
```